`sector-reader` is a leaf worker of the `market-researcher` managed-agent template in Anthropic's anthropics/financial-services repository. Of the template's three isolation tiers, it is the only one that touches untrusted documents, meaning third-party reports and issuer materials. Its tools are limited to `Read` and `Grep`, it has no connectors, and what it returns is JSON that is length-capped and schema-validated.